Zofia's firmware team hosts its code on GitLab, and she wants to see from the terminal whether her changes are ready to merge without opening the website.

On a branch with an open GitLab merge request, Claude Code v2.1.234 or later shows a clickable `MR !N` badge in the footer slot that otherwise holds the GitHub pull request link. Its underline is green when GitLab reports the merge request as mergeable, gray for a draft, and yellow for any other open state.

The badge refreshes as soon as a `git push` succeeds in the session, or a `glab mr` command that changes the merge request does, such as `glab mr create` or `glab mr merge`. It disappears once the merge request merges or closes. Zofia needs a remote pointing at her GitLab host and the `glab` CLI on her `PATH`, authenticated with `glab auth login`.